Requests billed to Acme's Claude organization from a developer's app start being refused by the Claude API. The likely explanations are few. Acme may no longer be linked, since the connection may have ended. Acme's account may hold no credit that is able to pay. Or spending hit a ceiling, either the cap Acme set for this app or the monthly spend limit of Acme's organization. These are the usual causes of a refused request in Linked billing, a beta feature.